Seamless is a plugin listed in the Claude marketplace on claude.com, where it carries the tagline "Find leads and automate outreach". According to its listing, Seamless.ai connects prospecting, outreach, and campaign management for B2B (business-to-business) companies. The listing pitches the plugin with the line "Your entire sales pipeline, running inside Claude." and offers an "Add to Claude" link.